**Porting Claude Managed Agents cURL calls into our own HTTP client. Which requests share one header set, and which are the odd ones out?**

Session and agent calls (interrupt, get, list, delete, create) all reuse one bash array, passed as `"${HEADERS[@]}"`:

```bash
HEADERS=(
  -H "Content-Type: application/json"
  -H "x-api-key: $ANTHROPIC_API_KEY"
  -H "anthropic-version: 2026-10-21"
  -H "anthropic-beta: managed-agents-2026-04-01"
)
```

The three file calls are the exceptions. Upload, list and download each spell out their headers individually, and none of them sends `Content-Type: application/json`. All three send `x-api-key` and `anthropic-version: 2026-10-21`. Only the listing, `GET /v1/files?scope_id=$SESSION_ID`, adds `anthropic-beta: managed-agents-2026-04-01`. The upload (`POST /v1/files`) and the download (`GET /v1/files/$FILE_ID/content`) use just the first two.